Setting up Vertex AI and making a request to Claude are starting points for anyone who plans to call Claude through Google Cloud. Claude Academy teaches both, after a lesson on accessing the API, and continues with multi-turn conversations, system prompts, temperature, response streaming, controlling model output and structured data. All of these lessons sit in the course "Claude with Google Cloud's Vertex AI", in the section named "Accessing Claude with the API".